**Q: What are self-hosted sandboxes in Claude Managed Agents for? When would anyone pick one over the cloud sandbox?**

They exist for workloads whose compliance or data-residency requirements call for execution on infrastructure you control. In Claude Managed Agents (beta), the environment is the configuration for where sessions run, and it can point to a self-hosted sandbox on your own infrastructure in place of the Anthropic-managed cloud sandbox.

Keep this separate from a broader option with a similar name. A self-hosted sandbox covers self-hosted execution. Self-hosted Claude Managed Agents covers the self-hosted service: the whole Managed Agents service running on your own infrastructure. Choose the first to control where the sandbox runs, and the second to host the entire service.